The Zoom plugin's Token and Scope Troubleshooting guide says that a "works on my account" failure usually means one of four things:

- a different account plan or different features enabled
- a missing admin role or privilege
- an endpoint that requires an `:admin` scope while the token only has a user scope
- the wrong `me` semantics for the app type

The Zoom plugin is a partner-built Claude plugin in Anthropic's knowledge-work-plugins GitHub repository.